**Microsoft Entra tile on the Workload identity page**

The **Microsoft Entra** tile appears in the Claude Console after you click **Connect workload** on the Workload identity page (`platform.claude.com/keys/workload-identity`). Selecting it starts a wizard for Workload Identity Federation, the mechanism that lets an Azure Kubernetes Service (AKS) pod running Entra Workload Identity trade an Entra-issued token for an Anthropic access token. The wizard walks through three resources and creates them for you: a federation issuer for the Entra tenant, a service account, and a federation rule that matches the token's claims. The Admin API accepts the same values.